Every Friday, Hannah, a regional sales manager, plays the buyer in the same mock call for one rep after another. She wonders how much time a large company would get back if managers stopped doing this by hand, and whether reps would still show up to practice.

Snowflake offers a reported example. According to Anthropic's case study of Yoodli, a platform that uses Claude to run AI sales roleplays, Snowflake replaced manual roleplay sessions with Yoodli's AI-driven practice. It recovered more than 1,600 manager hours per quarter, time that had been spent running repetitive practice sessions. Participation reached 94% across more than 3,000 sales reps. The hours came back because an AI persona, a simulated character that listens and pushes back, took the role a manager used to play.